# Field reference: the Managed Agents webhook envelope

When a Claude Managed Agents resource changes state, Anthropic can POST a signed JSON body to an HTTPS endpoint that you register in the Console. The body is thin, holding an event type and resource IDs only. This is the body for a session that has gone idle:

```json
{
  "type": "event",
  "id": "whe_9d5c1f7e...",
  "created_at": "2026-03-18T14:05:22Z",
  "data": {
    "type": "session.status_idled",
    "id": "session_01XYZ...",
    "session_id": "session_01XYZ...",
    "organization_id": "8a3d2f1e-...",
    "workspace_id": "c7b0e4d9-..."
  }
}
```

| Field | Meaning |
|---|---|
| `type` | The outer label, `"event"`. It does not say what happened. |
| `id` | The `whe_`-prefixed identifier of the event. |
| `created_at` | The moment the event occurred. |
| `data.type` | The name of what happened, here `"session.status_idled"`. |
| `data.id` | A deprecated field. |
| `data.session_id` | The session concerned. |
| `data.organization_id` | The organization that the session belongs to. |
| `data.workspace_id` | The workspace that the session belongs to. |

Two rows are easy to misread. The key `type` occurs at both levels, and a handler chooses its branch from the inner one, `data.type`. The outer value only marks the body as an event.

The other is `created_at`. In the sample, 14:05:22 UTC on 18 March 2026 is when the session idled, whenever the request happened to be sent. The time of a delivery attempt is not in the body at all. It travels in the `webhook-timestamp` header, which accompanies each delivery together with `webhook-id` and `webhook-signature`.

Nothing in the envelope describes the session's contents or current state, so the receiver fetches the session to learn those.